`cert_file` and `key_file` are the two keys under `tls` in the proxy config of the MCP tunnels quickstart (Claude Platform, research preview):

```yaml
tls:
  cert_file: /data/tls.crt
  key_file: /data/tls.key
```

Both values are paths inside the `mcp-proxy` container, not on the host. The files come from the host's `./data` directory, which Compose mounts read-only with `./data:/data:ro`. The proxy uses this certificate, signed by a CA you control, to terminate inner TLS.